**Q: How do I change the resource name prefix or how long logs are kept when deploying the riv2025-long-horizon-coding-agent-demo infrastructure?**

The AWS CDK stack in Anthropic's archived riv2025-long-horizon-coding-agent-demo takes context variables, which are settings passed at deploy time in this form:

```bash
--context key=value
```

Three of them cover naming and logging. `projectName` is the prefix for all AWS resource names and defaults to `claude-code`. `environment` is an environment suffix that affects secret paths and the stack name, with a default of `reinvent`. `logRetentionDays` sets the CloudWatch log retention period and defaults to `7`. The repository was built for the AWS re:Invent 2025 demo and is no longer maintained.